**Q: A colleague mentioned that research labs can get Claude Team cheaply. Is that a real program, and can any lab count on getting it?**

It is real, and it's called the Claude Team plan for scientists. The program gives academic and non-profit research groups and labs discounted access to a Claude Team subscription plan. A place isn't guaranteed, though. The discounted pricing is only for verified research groups, and Anthropic offers it to a limited number of them. Your final pricing is confirmed after verification at sign up, so treat the advertised rates as settled for your lab only once that step is done. Terms also apply, and you can read them at anthropic.com/legal/team-plan-for-scientists-terms.